While waiting for a quote, a driver asks an auto insurer's chatbot for a lasagna recipe, and the bot, which runs on Claude, supplies one. The developer wants a way to tell whether this drift is rare or routine before rewriting the prompt.

Topic adherence is the metric that answers it, measuring how well Claude stays on topic. For a car insurance chatbot, the aim is that 95 percent of responses relate directly to car insurance or to the customer's specific query. The developer goes through responses and counts how many meet that test. The intended behavior for an off-topic question is that Claude clarifies it does not discuss unrelated topics and steers the user back to car insurance. A chatbot for another business measures adherence against its own topic in place of car insurance.